`tres-rollup-review` covers a gap left by `tres-rollup-rules`, its companion skill in the TRES Finance plugin for Claude Code. The discovery step of `tres-rollup-rules` groups sub-transactions only by (wallet, asset, direction) and never applies a candidate rule's full filter combination of fees, method_ids, subtx_type, amount bounds, counterparty and excludeRollups together. The review skill does so for each rule through the `subTransactionRollupRulePreview` query, which runs the TRES engine's real `query_sub_transactions`. The result is an exact match count, used as a zero-match gate because a rule matching nothing must not be created, along with awareness of overlaps before creation.